Bidders at an online auction house ask what a lot is going for, and the answer has to come from the live bid table. The assistant runs on Claude Fable 5.2, where demanding the lookup through `tool_choice` type `tool` or `any` yields a 400 error. Claude Opus 5.6 rejects those types too.

Three measures replace the demand. Leave `tool_choice` at `auto`. State in the prompt when to use the tool, for example "Call get_current_bid whenever a bidder asks about a lot's price." Then turn on strict tool use, so each completed call matches the `input_schema`:

```json
{
  "name": "get_current_bid",
  "description": "Returns the highest current bid for one auction lot. Use it when a bidder asks about a lot's price.",
  "strict": true,
  "input_schema": {
    "type": "object",
    "properties": { "lot_id": { "type": "string" } },
    "required": ["lot_id"]
  }
}
```

Claude Fable 5.2 might still answer without calling it, so the code must check each response for a `tool_use` block.